**A mentoring conversation about tuning Claude Sonnet 5**

**Junior:** Our planner ran on Claude Sonnet 4.6 at `max` effort. Should my comparison run Claude Sonnet 5 at `max` as well?

**Senior:** Matching names misleads you. Effort trades intelligence against token spend, and the scale differs between the models. Roughly, Claude Sonnet 5 at `high` compares to Claude Sonnet 4.6 at `max`, and its `medium` compares to the older `high`. Line up benchmark runs by the thinking length you observe.

**Junior:** I tried `medium` on the hard cases, and the reasoning was shallow. I'm drafting a longer prompt.

**Senior:** Raise effort first, to `high` or `xhigh`. If latency ever pins a service at `low`, add a line such as "This task involves multistep reasoning. Think carefully through the problem before responding."

**Junior:** The chat service has the opposite problem. Its system prompt is huge, and Claude Sonnet 5 thinks too often.

**Senior:** Large or complex system prompts can do that, and adaptive thinking can be steered. Try "Thinking adds latency and should only be used when it will meaningfully improve answer quality, typically for problems that require multistep reasoning. When in doubt, respond directly." Measure what it does to performance.

**Junior:** That service ran without thinking on Claude Sonnet 4.6.

**Senior:** Then revisit `max_tokens`, a hard limit that covers thinking plus response text. Also test thinking on at lower effort levels.

**Junior:** Its answers are wordy too.

**Senior:** Add "Provide concise, focused responses. Skip non-essential context, and keep examples minimal." If over-explaining persists, show Claude Sonnet 5 suitably concise replies. Positive examples tend to beat negative ones and "don't" instructions.